**`list_calendar_events`: a minimal `@beta_tool` function**

`list_calendar_events` is a one-argument example tool for the beta tool runner in the Anthropic Python SDK. It takes `date: str`, states its purpose in the first docstring line, documents the date format under `Args:`, and returns a string produced by `json.dumps`.

```python
import json
from anthropic import beta_tool

@beta_tool
def list_calendar_events(date: str) -> str:
    """List all calendar events on a given date.

    Args:
        date: Date in YYYY-MM-DD format.
    """
    return json.dumps(
        {"events": [{"title": "Existing meeting", "start": "14:00", "end": "15:00"}]}
    )
```